**Skipping approval prompts for one skill turn or for a whole session in Claude Code**

Claude Code offers two ways to pre-approve tools, and they last for different lengths of time. Session-long approval comes from allow rules in permission settings. Approval tied to a single skill starts once the user or Claude invokes that skill, and in the main conversation it is gone as soon as the user sends a message after the invoking turn finishes. That shorter grant is declared by naming the tools in the `allowed-tools` field of the skill's `SKILL.md` frontmatter.